**Q: I need more reps after a noisy comparison. I assume I can just add them to my existing `v1` variant, right?**

No. In the single-agent-loop skill from Anthropic's single-agent-loop-kit repository, you do not add more reps (repeat runs) of a task to a variant that has already been compared. A variant is one numbered version of the system scored on the eval, and `v1` is the first change made. The extra reps run on both sides, the last kept variant and the new one, under new names that pair up, such as `baseline-rerun-v1` and `v1-rerun`. One case is handled differently. When a task has only a harness error, filling it in goes in the variant it belongs to.